Note the run on which a control first shows `status` `failed` with a `null` `current_value` while your newest stored activity is absent or is not `control_failed`. In the Compliance API's daily Security posture check, that run starts a 15-day wait for a late Activity Feed activity, whereas row 10's wait runs from `attested_at`. The gap it signals is a missing attestation as Failed, and the case is row 11. No wait applies on your first run for the organization.